**Why held sessions are being deleted since December 17, 2026**

Users whose idle sessions were once on hold in Claude Desktop on third-party (3P) now lose them, permanently, under whatever retention periods apply to them. The protection ended on December 17, 2026, at 12:00 PM Pacific Time, when the app stopped reading the hold key. Keeping those sessions now means changing three period keys for the same people: `chatSessionRetentionDays`, `codeSessionRetentionDays`, and `taskSessionRetentionDays` (written `coworkSessionRetentionDays` on a Claude apps gateway and for devices older than Claude Desktop 19.28495.0). After every affected user's devices have the new values, delete the deprecated key, `sessionRetentionHold`.